**Where is the settings prompt for my plugin?**

*My Claude Code plugin declares `userConfig` options. I expected to be asked for values, but loading it with `--plugin-dir` shows no prompt. I tried `claude plugin install` from my terminal too. Same silence. Did I break the manifest?*

The missing prompt alone doesn't point to a broken manifest. Claude Code doesn't open the dialog for a plugin's `userConfig` options in either of those cases: loading through the `--plugin-dir` flag, or installing with `claude plugin install` in the shell.

You can open it yourself. Start a session in which the plugin is loaded, then run this inside the session with your plugin's name:

```text
/plugin configure <plugin-name>
```

For a plugin called `my-plugin`, that is `/plugin configure my-plugin`.